Claude Managed Agents handles large tool outputs by spilling them automatically to a file in the sandbox. The behavior applies to outputs from `agent_toolset` and MCP tools that exceed 100k characters, or about 25k tokens. The model is given a truncated preview together with the file path, and it can read the full content from that file. This handling was introduced on May 19, 2026.